In the month-end-prep skill from Anthropic's Small Business plugin, an output preference of docx, md, notion or canva changes how the close content is delivered. It becomes a DOCX file, a markdown file, a Notion page created through the connector at a named destination without overwriting anything, or a Canva Doc made as a new design each run, named with the date, with tables turned into lists. If Notion or Canva is not connected, Claude is to fall back to the visual HTML artifact and say why. The packet's xlsx and PDF keep their formats.